Cottages is a plugin listed in the Claude marketplace, at claude.com/marketplace/plugins/cottages. Its tagline is "Discover UK holiday cottages", and its listing carries an "Add to Claude" link for adding it to Claude. The plugin's subject is holiday cottages in the United Kingdom, and its purpose is to help a Claude user find them.